Keiko is building an inventory assistant for a bicycle shop. When Claude asks for a stock lookup, her code runs the function and adds only the output to the conversation, so the history holds an answer with no record of the request behind it.

Her traditional tool calling loop with the Claude API is missing a step. When `response.stop_reason == "tool_use"`, meaning Claude has paused to request a tool, the application first appends the assistant's full response to the conversation. Only after that does it run the tools and add their results. With the Anthropic Python SDK:

```python
if response.stop_reason == "tool_use":
    messages.append({"role": "assistant", "content": response.content})
    # then run the requested tools and fill tool_results
    messages.append({"role": "user", "content": tool_results})
```

The assistant message carries all of `response.content`, including text and tool use blocks. Each later result points back to its tool use block by ID.